The criteria used, the date and the outcome: these are what a platform writes down after testing a new customer against eligibility criteria that Anthropic approved in writing. That test comes first during onboarding. A customer who doesn't pass it is then looked up on Anthropic's eligibility list as well. The whole check exists because some of a platform's Claude customers can't get Enterprise Frontier Safeguards (EFS) through it.